**Can changes to a Claude Managed Agents scheduled deployment go through pull requests, the way our application code does?**

Yes. Deployments are one of the resource types that the `ant` CLI's `ant apply` command (version 1.30.0 or later) manages from files, alongside agents, environments, skills, memory stores and vaults. You describe the deployment in a repository file, review edits to it like any other change, and let `ant apply` bring the Claude API resource in line. Reviewers can see the plan with:

```bash
ant apply --dry-run .
```

Always commit `claude-lock.json`, the lockfile that records which resource ID each file created. If a CI run's lockfile never reaches your default branch, the next run creates the new resources again, scheduled deployments included. If that first run also updated a resource, the next run refuses to apply instead.